After turning on reuse of a repeated prompt, a developer at a verified kernel-fuzzing company notices that the first request of each session got more expensive. Every session opens with the same 500,000 tokens of source code sent to Claude Mythos 5.2.

The bump is how prompt caching is priced: storing content (a cache write) costs more than normal input, and reusing it (a cache read) costs far less.

| Operation | Rate per MTok | 500,000 tokens |
| :-- | :-- | :-- |
| Base input | $8 | $4.00 |
| 5m cache write | $10 | $5.00 |
| 1h cache write | $16 | $8.00 |
| Cache read | $0.20 | $0.10 |

MTok means one million tokens. A read on Claude Mythos 5.2 is 2.5% of base input. A 5m write plus one read totals $5.10, against $8.00 for sending the code twice uncached. A write that is never read only adds cost.